**Q: Any concrete examples of what web-artifacts-builder improved?**

Anthropic showed two in "Improving frontend design through Skills," dated November 12, 2025, without naming the Claude model version. The skill guides Claude to build artifacts with multiple files and tools like React. Asked for a whiteboard app without it, Claude output a very basic interface; with it, the app was much cleaner and more featureful, including drawing different shapes and text. Asked for a task management app without the skill, Claude produced something functional but very minimal. The version built with the skill included a "Create New Task" form component that lets users set a Category and Due Date on tasks.